A solo attorney spends most of her weeks in county courtrooms and wants to know whether Claude has an add-on made for people who try cases at that level. She finds one in the Claude marketplace on claude.com. It is a plugin called Trellis, and its full listed name is "Trellis - Claude for Trial Court Litigators". The name states the audience: lawyers who litigate in trial courts. The listing describes a plugin that connects Claude to state trial court dockets, rulings, verdicts and filings, which is the material her practice runs on. To add it, she opens the listing at https://claude.com/marketplace/plugins/trellis and uses the "Add to Claude" button, which opens in a new tab.